Drafting the allowed-hosts list for a dependency-upgrade agent, a developer adds a package index, a Git host, and `api.anthropic.com`, assuming the pods must talk to Claude.

With `egress.mode: gateway` in self-hosted Claude Managed Agents on Kubernetes, sandboxes reach listed hosts through the egress gateway. Remove `api.anthropic.com` from that list. These sandboxes don't need it, because your server makes the model calls. Listing it also opens an exit: code that brings a Developer API key of its own can send data out through it.

Apply the same scrutiny to the remaining entries and list only hosts that the agent's commands need. Code in a sandbox can send data to any listed host that accepts uploads, and a Git host is one example. If the upgrade commands never contact that Git host, it doesn't belong on the list.